An engineer who recently joined Anthropic opens a pull request on anthropics/claude-code-playground and is surprised when an automated check asks for a signature. He had assumed that such paperwork applied only to people outside the company.

The check is the CLA Assistant workflow. According to the repository's CONTRIBUTING.md, it checks pull requests "including those from Anthropic staff", so employment at Anthropic brings no exemption. The workflow asks each contributor to sign the Contributor License Agreement, abbreviated CLA, whose text is kept in the file `CLA.md` in the repository. The engineer reads `CLA.md` and signs as the workflow asks. The same request would reach an outside contributor, although the repository is not accepting outside contributions yet.